**`order_by="requests"` applied to actors (Python SDK)**

`order_by="requests"` ranks rows of `client.beta.organization.analytics.usage.list` by request count, largest first. Paired with `group_by=["actor"]`, it lists the busiest users, service accounts, and API keys; an actor is the identity a request is attributed to. The method belongs to Claude Platform's beta Usage and Cost Analytics API.

```python
client = anthropic.Anthropic()

rows = client.beta.organization.analytics.usage.list(
    starting_at="2026-09-01T00:00:00Z",
    ending_at="2026-10-01T00:00:00Z",
    group_by=["actor"],
    order_by="requests",
    limit=25,
)

for row in rows:
    print(f"{row.group.actor}: {row.usage.requests}")
```

The SDK fetches later pages during iteration, so `limit=25` is only the page size.